The `role` argument of `client.organization.users.update` sets a member's organization role through the Claude Admin API in the Python SDK. The call identifies the member by a `user_...` ID given as the first argument and returns the user with `id` and `role`. IDs come from `client.organization.users.list`, where each item shows `id`, `email` and `role`. For a Claude Console organization, the update sends an access token from `ANTHROPIC_AUTH_TOKEN`, so `ANTHROPIC_API_KEY` has to be unset first.

```python
client = anthropic.Anthropic()

user = client.organization.users.update(
    "user_01WxYzAbCdEfGhJkMnPqRsTu", role="developer"
)

print(f"id: {user.id}")
print(f"role: {user.role}")
```